**System policies for Claude Desktop**

System policies are the settings through which administrators on Team or Enterprise plans control Claude Desktop, Anthropic's desktop app. Both plans can use them. The Enterprise plan adds a second route: owners can set several of the same controls in Organization settings, a beta option that works without a mobile device management (MDM) tool. An MDM tool is still needed when the organization wants something that only an MDM key adds. Organization settings cover several of the Claude Desktop controls, not all of them.